**Owning the bucket doesn't mean reading the objects**

An engineer who opens the company bucket hoping to read what an Enterprise Frontier Safeguards workspace (beta, Claude Platform) sent and received will not get that from the sealed objects. They hold prompts, responses and model reasoning under encryption in Anthropic's format, and they stay unreadable to your team even in storage that you own. This material is called Sealed Safety Data, and the workspace setting that names its destination is **Sealed Safety Data storage**.